The chief operating officer of a bike-share company wants one line in the quarterly slides: how many Claude Enterprise security controls passed, out of how many. The developer searches the JSON for a total and finds none.

The Compliance API's Security posture response holds no score and no counts, overall or by group, so the client computes them from `controls`. To count as the summary line on the Security posture page does, the passed number is the entries whose `rating` is `passed`. The total is the entries rated `passed`, `failed` or `not_attested`, minus those whose `status` is `attestation_not_enabled`. In Python, with the parsed response in `body`:

```python
controls = body["controls"]
passed = sum(c["rating"] == "passed" for c in controls)
total = sum(
    c["rating"] in ("passed", "failed", "not_attested")
    and c["status"] != "attestation_not_enabled"
    for c in controls
)
```

The result can still differ from the page's figure, since the response leaves out some controls.